**Two extra clicks some organizations need when attaching a CMEK key**

Certain Claude Platform organizations meet additional steps while attaching a customer-managed encryption key (CMEK) to a workspace, which is an irreversible action. Right after choosing the workspace, they select **Standard data retention**, because **Encryption key** isn't displayed until they do. After **Save**, they also have to click **Accept** on the data retention terms. These steps apply to organizations with legacy zero data retention, known as Legacy ZDR.